An open-source subtitle translator wants only pushes to its main branch to deploy against the Claude API. The maintainer's first draft identifies the repository by its name.

Workload Identity Federation rules, which let CI swap an identity token for a short-lived access token, should match `claims` that identify the workload: the repository, its owner, the branch or environment, and the event that started the run. Claims holding IDs are preferable, because someone can reuse a name after a rename or deletion. On GitHub Actions, `repository_id` identifies the repository. In Anthropic's Terraform provider, `anthropic_federation_rule` takes:

```hcl
match = {
  claims = {
    repository_id       = var.github_repository_id
    repository_owner_id = var.github_repository_owner_id
    ref                 = "refs/heads/main"
    event_name          = "push"
  }
}
```

Both variables are strings holding numeric IDs. Running `gh api repos/example-org/research-agents --jq '.id, .owner.id'` with your repository's full name prints the repository ID, then the owner's.